Claude fits legal teams that want summaries to be both standardized and verifiable. On the first point, it can follow a predetermined format, so professionals grasp key points quickly and compare documents more easily. On the second, it can be prompted to include accurate citations for all referenced legal points, so a reviewer can verify the summarized information. The citations are something the prompt asks for.